**My Claude summaries of legal agreements read well, but they skip things my users care about. What did I miss?**

Most likely you skipped a planning step: determining the details the summary should extract. No document has a single correct summary, so without clear direction it can be difficult for Claude to determine which details to include. A well-written summary can therefore still leave out what your users wanted. Identify the specific information that must appear, ideally before you build, and give Claude that direction. For a sublease agreement, for instance, you might require the parties involved, property details, term and rent, responsibilities, consent and notices, and special provisions.